`references/honest-limits.md` is a reference file of the binder-gauntlet skill in the anthropics/life-sciences repository. It holds the limits language, the wording that states what computational checks on designed protein binders do and do not show. When Claude writes the skill's validation dossier, it is told to use that language verbatim or close to it. One of the limits, for example, is that confidence filters do not predict affinity.